Workload Identity Federation (WIF) and the Developer API key are both options for server-side code that calls the Claude API, and one condition separates them. WIF gives the code short-lived tokens, but it needs the host to supply a signed token saying what the workload is. A Developer API key, a secret you create and send with each request, is the choice when the host supplies no such token.